`UsageTracker`, the React Native/JavaScript sample class in the partner-built Zoom plugin's "Minutes Calculation for Billing" guide, holds two pieces of state for a Video SDK session. One is `sessionStart`, set in `onSessionJoin()`. The other is a `Map` of participants keyed by `user.id`. `onUserJoin(user)` adds an entry with the name, a `joinTime` of now and a null `leaveTime`, and `onUserLeave(user)` fills in `leaveTime` with the current time.

```javascript
onSessionJoin() {
  this.sessionStart = new Date();
}

onUserJoin(user) {
  this.participants.set(user.id, {
    name: user.name,
    joinTime: new Date(),
    leaveTime: null
  });
}
```